**What `acme-labs/*` means in a Claude Tag Bundle's repository list**

A value like `acme-labs/*` covers all the repositories that Claude's GitHub App reaches in the `acme-labs` GitHub organization, following the pattern `owner/*`. A value like `acme/api` follows `owner/repo` and points to a single repository. Either pattern gains a `host/` prefix when the repositories live on a GitHub Enterprise host. These are the entry forms of `repositories`, the write-access array that the Claude API's beta Get Bundle Repositories endpoint returns for a Claude Tag Bundle.